`find_outside_counsel` is the single tool named under the Tools heading in the Claude marketplace listing for TopCounsel by The L Suite. No other tool appears in that list. The plugin to which it belongs helps users find the right outside counsel for a specific matter, using insights and rankings from The L Suite, a community of in-house counsel.